# Code Review: JSON-RPC Helpers for an MCP Client and Server

These TypeScript helpers target Model Context Protocol (MCP) specification 2026-07-28.

```typescript
// client
const makeRequest = (method: string) => ({ jsonrpc: "2.0", id: null, method });
const onTimeout = (id: number) =>
  ({ jsonrpc: "2.0", id, error: { code: -32001, message: "timeout" } });

// server
const quotaError = () =>
  ({ jsonrpc: "2.0", error: { code: "-32500", message: "quota used up" } });
```

**`makeRequest`: blocking.** MCP departs from base JSON-RPC by forbidding a `null` ID. Each request needs a string or integer, and a constant will not do, because the ID MUST NOT equal that of any request this client has sent and not yet had answered. A counter solves both problems.

**`onTimeout`: needs changes.** A timeout raised inside the client is a purely local error, and the specification currently assigns no codes to local errors. The object built here looks exactly like a reply from the server. Local errors in JSON-RPC-shaped structures should be impossible to mistake for errors received from the peer, so throw a distinct error class instead.

**`quotaError`: blocking, for three reasons.**

- The `code` is a string, and error codes MUST be integers.
- The `id` is missing. An error response MUST carry its request's ID unless a malformed request made the ID unreadable, which is not the case here.
- The value `-32500` lies within the JSON-RPC reserved range, `-32768` to `-32000`. A code for a purpose that MCP does not define SHOULD be allocated outside it.

A corrected version, using the optional `data` member, which accepts any type:

```typescript
const quotaError = (id: string | number) =>
  ({ jsonrpc: "2.0", id, error: { code: 4001, message: "quota used up", data: { used: 100 } } });
```